**Q: Pasting long reference pages into the prompt whenever I ask Claude about its own API feels clumsy. Has anyone written a compact version I could hand it instead?**

Yes, and it comes from the Claude Platform documentation itself. The page is titled "API primer for Claude ingestion", and you can find it at https://platform.claude.com/docs/en/claude_api_primer. It is a concise guide to the Claude API, and its intended reader is Claude: "ingestion" here means that the model takes the text in. So when your goal is to give Claude a short account of the API, you don't need to condense the reference pages by hand. Supply the API primer, which was written for exactly that use.